**I assumed RileyBot is a text-only chat box that adults can't see into. True?**

That's mistaken on both counts. Anthropic's case study on RileyBot, a learning assistant for K-12 students, says it uses Claude to give feedback on student work through photo uploads, and that it enables voice conversations for natural interaction. Students therefore aren't limited to typing.

Adults have a view into the activity as well. RileyBot flags inappropriate content for teacher review, and it gives parents visibility into their children's AI interactions.